`option.WithConfig` and `option.WithConfigQuiet` do the same thing in the Anthropic Go SDK v2, which uses Claude API version `2026-10-21`. The quiet variant existed to suppress a credential warning that v1 logged. That warning is gone in v2, so `option.WithConfigQuiet` is deprecated, and code that calls it can use `option.WithConfig` for the same result.